**When the shell cannot find `nextflow`**

A shell that cannot locate Nextflow needs `~/bin` on its path, since that is the folder where the quick install places the binary. Running `echo 'export PATH="$HOME/bin:$PATH"' >> ~/.bashrc` writes the path change into the shell config, and `source ~/.bashrc` loads it afterwards. These two commands are the answer to "Nextflow not found" in the installation guide of the nextflow-development skill, part of Anthropic's bio-research plugin.